A portfolio manager is in a hurry and asks Claude for a price target on a software company before any projections exist. Under the initiating-coverage skill in Anthropic's financial-services repository, valuation is Task 3, and it cannot start without the financial model built in Task 2. It needs four things from that model: 5 years of projected free cash flow (unlevered FCF serves as the input to the discounted cash flow analysis), revenue projections, EBITDA projections and terminal-year metrics. The skill warns that starting without the model results in incomplete work. If Task 2 is not complete, Claude is told to stop immediately, inform the user that Task 2 (Financial Modeling) must be done first, and not create placeholder valuations. The manager's next request should therefore be Task 2.